**I launch a fresh shell process for every command Claude requests. Seems cleaner. Any downside?**

You lose the persistent session that Claude's bash tool is built around. Session state is client-side: your application is responsible for maintaining the shell between turns, and it does that by keeping one bash process alive across tool calls. A new process per command drops the working directory and environment variables that earlier commands set. Consider this sequence, written as a Python list:

```python
commands = [
    "cd /tmp",
    "echo 'Hello' > test.txt",
    "cat test.txt",  # The session is still in /tmp
]
```

In one persistent session, the last two commands run in `/tmp`. Route each `tool_use` command to that same process and return its output in a `tool_result`.